Running a warehouse integration that should receive stock alerts indefinitely, Bashir has been asking the MCP server for a one-year lifetime as a stand-in for "forever".

The MCP Events Extension (SEP-3415, created 2026-10-05, status Final) gives him an explicit way to ask. In a webhook subscription request, the client suggests a TTL (time to live), and this value asks for no expiry:

```
ttlMs: null
```

The server may grant it as no expiry, but the server's grant is authoritative and may be shorter, so Bashir has to check what he received. The proposal reasons that a one-year TTL is practically unlimited anyway, and that being explicit attaches real obligations to the granting server: durable state, failure-based collection, and no expectation of an unsubscribe.